One Claude Enterprise organization (the boundary around members, groups, settings, and data) is the right choice when none of three situations applies: business units needing separate contracts with Anthropic, distinct identity providers that cannot be joined into one shared sign-in, or one part of the company that must be walled off from another's data. With a single organization, controls live in one place, groups do the internal separation, and each later rollout decision is made once instead of once per organization.